# Chart 2 or chart 3: choosing a path when the MCP tunnel Helm chart doesn't match

Setup for a Claude Enterprise MCP tunnel on Helm can stop with this message:

```text
this release runs chart 2.x, and this is chart 3.x
```

The release runs chart 2, but the command pointed at chart 3. There are two ways forward.

| | Move to chart 3 | Stay on chart 2 |
| --- | --- | --- |
| Name in the chart address | `tunnel` | `mcp-tunnel`, whatever your install is called |
| Values | A new `values.yaml` | Leave out `tunnel.connectTokenSecret` |
| Procedure | Follow "Upgrading from research preview" | Use the chart 2 address |

An Owner can add context from claude.ai. A tunnel page with no **Connect tokens** section marks a research preview tunnel, and the prescribed step for it is that same upgrade. If the **Tunnels** page offers nothing beyond archiving and revoking, the organization has lost the use of tunnels.

## If setup fails on release 3.0.0 or later

Look for `init failed` and the cause logged with it. A status after `registering certificate` selects the fix.

```bash
kubectl -n mcp-tunnel logs job/mcp-tunnel-setup
```

Substitute your install's name for `mcp-tunnel` in that command if it differs. A 503 needs no new setup token, so run setup again later with the one you have.

Docker Compose installs log the Helm chart's names too. There, `tunnel.id` corresponds to `TUNNEL_ID` and `tunnel.domain` to `TUNNEL_DOMAIN` in `.env`, and each key of the `mcp-tunnel` Secret is a file in `data/`.